**I assumed I'd send the user and Workspace in a JSON body when fetching a Workspace member from the Claude API. What should the body look like?**

Those two values don't go in a body. The Claude API's Get Workspace Member endpoint is a GET request that takes both identifiers as path parameters, so they are part of the URL itself:

- `workspace_id` is a string holding the ID of the Workspace.
- `user_id` is a string holding the ID of the User.

They slot into `/v1/organizations/workspaces/{workspace_id}/members/{user_id}`. With the IDs from Anthropic's example response filled in, the full address reads:

```
https://api.anthropic.com/v1/organizations/workspaces/wrkspc_01AbCdEfGhJkLmNpQrStUvWx/members/user_01WxYzAbCdEfGhJkMnPqRsTu
```